# Decision guide: a user can't resume a session over SSH in Claude Desktop

A user in a Claude Desktop SSH remote session wants to continue a Claude Code session saved on the remote host with `/resume`. Ask how far they get, and follow the matching branch.

**Is `/resume` absent from the slash menu?** Confirm that the device has the Claude Desktop version that the command needs and that it sends requests straight to Amazon Bedrock. If the version is older than 18.19841.0, also confirm that the session is new and that no message has gone out.

**Does the list fail with `Your organization's settings don't allow resuming sessions from this host or folder.`?** Review the host against `sshHostAllowlist` and the folder against `allowedWorkspaceFolders`. Then check that the credential kind is one that works on a remote host.

**Does it fail with `Can't list this host's sessions.`?** The host isn't holding the session to Amazon Bedrock. Your first check is whether the host's managed settings have neither `"parentSettingsBehavior": "merge"` nor an `allowedProviders` list. For any other cause, read the log.

**Is the list empty, showing `No Claude Code sessions found in this folder on the host.`, or short one session?** Ask which folder the session was saved for. Only the real path of the picked folder and its Claude Code worktrees are covered, so a subfolder's session is left out.

**Is the folder right, with the session still missing?** The folder may hold many newer session files. The session's own file may be over 64 MiB, too slow to check, or contain a reply from another provider. `Only recent sessions that ran on Amazon Bedrock are listed.` can appear. Have the user resume that session in a terminal on the host.